A database table at a laundry pickup startup stores Anthropic's log signing keys, and the schema draft uses the 8-character short code as the unique identity of each key, salted with the log's name.

Both choices misread the fields of the Access Transparency transparency log (beta, Compliance API). A key's `fingerprint` is the SHA-256 of its DER `SubjectPublicKeyInfo`, written as 64 lowercase hex digits. The `key_hash` is the first 4 bytes of that value. It selects which key matches a checkpoint's signature line and is not an identity, so the table should identify keys by `fingerprint`. In Python:

```python
import base64, hashlib
fingerprint = hashlib.sha256(base64.b64decode(public_key)).hexdigest()
key_hash = fingerprint[:8]
```

No name enters this computation. The rule is the ECDSA note-verifier one, covering key bytes only, so `key_hash` stays the same across origins. The name-dependent key ID in the base signed-note format applies to Ed25519 keys.